**Q: Who can see a Claude Code artifact? Can I post one publicly?**

You can't make one public. An artifact, the live web page that Claude Code builds from a session's work, is private to its author by default. When you're ready, you can share it with your teammates and your organization directly from the page. Sharing stops at the organization's boundary: according to Anthropic's June 18, 2026 announcement, artifacts are viewable only by authenticated members of your org and cannot be made public.